Two kinds of ARN can be confused when working with customer-managed encryption key (CMEK) registrations on Claude Platform on AWS. The AWS KMS key ARN goes into the request path after URL-encoding, filling `{id}` in `/v1/organizations/external_keys/{id}`. A workspace ARN does not help in the IAM statement, because the external key actions are account-scoped and such an ARN has no effect on them. Statements for `RegisterKey`, `GetKey`, `ListKeys`, `UpdateKey`, and `DisableKey` call for `Resource: "*"`.